At the end of every run, a landscaping estimator's backend asks the agent to type out the names of the cost sheets it made, then parses the reply with a fragile regular expression. Claude Managed Agents (beta) offers a direct query. Files that the agent wrote to `/mnt/session/outputs/` during a session (one run of the agent) can be listed through the files endpoint, with the session ID passed as the `scope_id` query parameter:

```bash
curl "https://api.anthropic.com/v1/files?scope_id=$SESSION_ID" \
  -H "x-api-key: $ANTHROPIC_API_KEY" \
  -H "anthropic-version: 2026-10-21" \
  -H "anthropic-beta: managed-agents-2026-04-01"
```

Three headers go with this cURL request: `x-api-key`, `anthropic-version: 2026-10-21` and `anthropic-beta: managed-agents-2026-04-01`. The developer tells the agent to save cost sheets in `/mnt/session/outputs/`, since that is the directory this listing is for, and drops the parsing code.